**Q: I assumed the MCP client collects the third-party OAuth token and forwards it to the server with every call. Is that how it works?**

No. In external authorization through URL mode elicitation (Model Context Protocol, version 2026-07-28), where a server sends the user to a URL to authorize an outside service, the client never sees those tokens. The user completes the OAuth flow directly with the third-party authorization server, and that server redirects back to the MCP server. The MCP server stores the third-party tokens securely, bound to the user's identity. Later MCP requests draw on the stored tokens to reach the API of the third-party resource server.

Third-party credentials MUST NOT transit through the client, and the MCP server MUST NOT transmit them to it.